**When the command-line worker stops being enough**

A logistics startup prototyped its shipment-tracking agent with the `ant` CLI worker for Claude Managed Agents self-hosted sandboxes (beta). The worker is the process that claims sessions on the startup's hosts. Now the team wants the agent to call its own in-house carrier lookup, and wants the worker to start only when a session begins running.

Both wishes point to an SDK worker. The carrier lookup is a custom tool, and starting on an event is webhook-triggered operation. The `ant` CLI worker supports neither one. The SDK workers in Python, TypeScript, and Go support both.

The team keeps its other options after switching. Always-on polling, where a long-running process checks the queue continuously, works with the CLI and the SDKs alike. So does sandbox per session, which launches a fresh sandbox for each claimed session. A team that needs only those two capabilities can stay on the CLI.